A Claude Code user who would rather ask in natural language than write SQL can have the request converted into read-only SQL and run via MCP. The read-only condition is part of how the command is described. In the official SingleStore plugin for Claude Code, made by SingleStore, the slash command that performs this translation is the following:

```
/singlestore-query
```